**I run ads and I'm wary of channel-reported revenue. Am I right that the commerce-agents marketing skill doesn't treat it as proven?**

You are right. In anthropics/commerce-agents, the merchant agent's marketing-campaigns skill instructs Claude to report attributed revenue as "the channel's claim about what it drove". The figure is therefore presented as something the channel says about its own contribution. The skill also sets a condition for spelling out the caveat: Claude is told to state it where it would change the conclusion. If a judgment about a campaign would come out differently once the number is read as a claim, the review should say so.